**Q: New litigation matter just came in. What does Claude for Legal's intake agent actually write?**

Matter Intake writes two files, `matter.md` and `history.md`, and it appends to the log. Its purpose is uniform intake for a new matter. The agent belongs to the `litigation-legal` plugin in Anthropic's Claude for Legal repository and runs with:

```
/litigation-legal:matter-intake
```

Matter Intake is different from Demand Intake (`/litigation-legal:demand-intake`) in the same plugin, which gathers context before a demand letter is drafted. It is also separate from Clinic Intake (`/legal-clinic:client-intake`), the structured client intake in the `legal-clinic` plugin. What Matter Intake writes is a draft for attorney review.